Cora agents are the automation feature of Cora, a plugin in the Claude Marketplace that brings a company's customer operation into Claude. Users build these agents and schedule them. According to Cora's listing, the agents "watch for signals and run the work themselves." The listing presents this as the step that follows querying data and taking action, introducing it with the words "Then automate it."